The billing team at a coworking-space operator wants its own connection between Claude and an invoicing server. A teammate offers last year's shell history: paste the same commands, get the same result. The membership team's connection, built with those commands, is still serving traffic.

Pasting them unchanged is risky. An MCP tunnel stack in Claude Enterprise is installed under a name, and the existing install is called `mcp-tunnel`. Reusing that name for a second install can replace the stack that is running. The billing team should leave the membership install alone and choose a separate name, such as `mcp-tunnel-3`. That name then stands in for `mcp-tunnel` in each step and command for the new install. On Helm, the release name should still contain `mcp-tunnel`, as this example does.